**Briefing: CCPA/CPRA coverage in the `/compliance-check` skill**

*What the tool is.* `/compliance-check` belongs to the Legal Productivity Plugin for in-house legal teams, whose primary home is Cowork, though Claude Code can run it too. The skill file is `legal/skills/compliance-check/SKILL.md` in Anthropic's repository anthropics/knowledge-work-plugins. Given a business initiative, marketing campaign, product feature or other proposed action, it identifies regulations that apply, approvals that are required and areas of risk. It does not provide legal advice, and qualified legal professionals should review its assessments.

*Who falls under the law.* The skill says that the California Consumer Privacy Act / California Privacy Rights Act (CCPA/CPRA) applies to businesses that collect personal information of California residents and also meet revenue, data volume or data sale thresholds.

*What consumers may request.* The skill lists five rights:
1. To know what personal information is collected, used and shared.
2. To have their personal information deleted.
3. To opt out of its sale or sharing.
4. To have inaccurate personal information corrected, which is a CPRA addition.
5. To limit the use of sensitive personal information to specific purposes, which is also a CPRA addition.

*What businesses must do.* Discrimination against consumers who exercise these rights is not allowed. A privacy notice has to be provided at or before collection, and it must describe the categories of personal information collected and the purposes. Contracts with service providers must restrict use of personal information to the specified business purpose.